A build engineer named Hana is writing type definitions for an agent whose history includes shell commands run by Claude. She copied her types for Python results and wonders whether the names carry over.

The fields are similar, but the Claude Messages API gives bash its own type names. The outer block is `bash_code_execution_tool_result`, with a `tool_use_id`, an optional `cache_control` and a `content`. That `content` has two forms: a `bash_code_execution_tool_result_error` or a `bash_code_execution_result`. The second form has `stdout`, `stderr`, `return_code` and a `content` array of `bash_code_execution_output` items, each with a `file_id`. Hana needs the `bash_` prefix at every level when she sends the block in `messages`.

```json
{
  "type": "bash_code_execution_tool_result",
  "tool_use_id": "srvtoolu_01Example",
  "content": {
    "type": "bash_code_execution_result",
    "stdout": "report.csv\n",
    "stderr": "",
    "return_code": 0,
    "content": [
      {"type": "bash_code_execution_output", "file_id": "<file id>"}
    ]
  }
}
```